"Rate this code" is the entire instruction that Yuki, a data engineer, sends to a second AI model along with each generated snippet. The model never sees what the snippet was meant to do, and nothing tells it how to shape its reply.

Yuki has started a model grader, meaning an AI model that assesses another output, but the grading prompt is too thin. Claude Academy's course on Claude with Google Cloud's Vertex AI says it should be comprehensive and include four things:

1. A clear role definition for the grader, such as "You are an expert code reviewer."
2. The original task.
3. The AI-generated solution to evaluate.
4. Specific output format requirements.

In the course's Python example, the task and solution are inserted into an f-string prompt with these lines:

```
Task: {test_case["task"]}
Solution: {output}
```